**Literal compliance with legacy scaffolding in newer Claude models**

Legacy scaffolding, the dated instructions still sitting in a prompt written for an older Claude model, is followed more literally by newer Claude models than by the older ones. A model swap evaluated with such a prompt therefore gives a skewed result. The candidates can end up ranked in the wrong order, and the swap can even add cost. Auditing the prompt before comparing models keeps the evaluation from measuring the old instructions instead of the models.